Drafting a status update during a cloud outage, the developer of an interior-paint color advisor types "no data is affected," then hesitates. The service holding the company's encryption key has been unreachable all morning.

The sentence is half right. On Claude Platform, the advisor's workspace uses a customer-managed key (CMEK): Anthropic encrypts the data using a key that lives in the company's key management service. The feature comes with Enterprise Frontier Safeguards, which is in beta, or Enterprise Data Controls. An outage of that service treats old and new data differently:

- **Already stored data** is unchanged. Once the key stops working, Anthropic can't decrypt what it protects until the service is reachable again.
- **Records Anthropic can't encrypt during the outage** aren't kept.

An accurate update says that existing data is intact and that records from the outage period may be missing.